**Resolving `a key is written twice` in the settings file**

Seeing `a key is written twice` in the log of a self-hosted Claude Managed Agents server means that the settings file has two sections under the same name. Combine them into a single section that holds the contents of both. As with other settings errors on this server, restart it after editing the file.